**`permissions.denyInsteadOfPrompting`**

`permissions.denyInsteadOfPrompting` is a Claude Code settings key that, when `true`, makes Claude Code deny steps needing your approval instead of stopping to ask. For a Claude Desktop SSH session, set it in `~/.claude/settings.json` on the remote machine before you start the session. It requires Claude Code v2.1.319 or later on that machine. Remove the key when you're back: while it remains, Claude Code keeps denying those steps and omits its question and plan tools.